**With 40 cases and `reps` set to 2, how many lines should a round's `results.jsonl` end up with?**

Eighty. In the `/claude-api hillclimb` layout for improving a Claude app against an eval, `results.jsonl` has one JSON line for every case and every rep (a rep is one repeated run of a case). Case `case_17` therefore appears once with `"rep": 0` and once with `"rep": 1`.

While the eval is still running you will see fewer lines, because the runner should append each line the moment its case completes. That habit protects finished work: if the process crashes at case 30, the lines already written stay on disk. Each variant directory, such as `baseline/` or `v1/`, has its own `results.jsonl`.